Version 22.13 or later of Node.js, available on the PATH, is the one prerequisite that every user of the Claude for Healthcare contract skill needs, and a startup check reports when it is absent or out of date. No package install is otherwise required unless the contracts include scanned documents or Office formats, in which case liteparse must be installed. These are the requirements of the local documents server behind Anthropic's Contract Reasoning skill.